The Default Workspace of a Claude API organization is open to every user whose organization role allows API access. When separating your customers' traffic by zero data retention (ZDR) eligibility, keep both the eligible group and the ineligible group out of it and use dedicated workspaces. Those new workspaces inherit nothing from existing ones, so check their spend and rate limits before sending traffic. A company that uses US-only inference checks their data residency settings too.